Two agents at a furniture retailer hit the same error on the same day, `tool_use_limit_reached_error`. One re-tags products using only MCP tools. The other was told to write an entire seasonal catalog in a single step.

Self-hosted Claude Managed Agents raises this error for two reasons. The tagging agent met the first: its primary thread reached 500 replies in a row that called tools, with no answer from a worker (the process that runs tools such as `bash`) or a client between them. That limit can't be changed.

The catalog agent met the second: replies ran out of room during a tool call. Here the message begins with `This turn stopped because 5 model responses`, and the remedy is to ask for the work in smaller pieces.

In both cases a `user.message` continues the session. If your client sends it automatically, set a session budget, or spending is unlimited.